An MCP Working Group or Interest Group that was already running when the Model Context Protocol's group governance rules were accepted kept its standing and skipped the formation process for groups (Section 1.9 of those rules). It still had 8 weeks from acceptance to write a charter matching the standard template in Part 2. This grandfathering arrangement is the backward compatibility provision of SEP-2149, MCP Group Governance and Charter Template, created 2025-01-15 and now Final.